`option.WithJSONSet("data.last_name", "Doe")` shows how the Anthropic Go SDK sets a nested field in a Claude API request body when the params struct has no such field. The first argument is an sjson path, following the syntax of github.com/tidwall/sjson: `data` is the enclosing object and `last_name` is the key inside it. The second argument, `"Doe"`, is the value written there.

```go
// Foo is a made-up resource; params is a FooNewParams value
client.Foo.New(context.Background(), params, option.WithJSONSet("data.last_name", "Doe"))
```